**We're moving Claude Tag to a new Slack channel through Terraform. Will memory and plugins follow, and what should I save first?**

Neither follows. Changing `slack` on `anthropic_beta_claude_tag_slack_channel` replaces the resource, and the new channel receives none of the old channel's sessions or memory. It also misses any configuration that Terraform doesn't show, the list of plugins being one example.

Do two things before applying, since the old channel's removal is permanent. Open the old channel in claude.ai and note the configuration that Terraform doesn't display. Then export any transcripts that you must keep. Transcripts identify the channel by its agent ID, so look for that ID when finding them. This concerns the Claude Tag beta for Claude Enterprise organizations.